**`reloadPlugins()` (Claude Agent SDK for TypeScript)**

`reloadPlugins()` is an SDK method introduced in version 0.2.85 of the Claude Agent SDK for TypeScript. Calling it reloads plugins. The caller then receives refreshed information of three kinds: the commands, the agents, and the status of MCP (Model Context Protocol) servers as they stand after the reload.